**Q: Quick list, please: what kinds of jobs should go to Claude Code subagents?**

Five categories appear in Anthropic's guide "How and when to use subagents in Claude Code" (April 7, 2026) as work that benefits from delegation to subagents, the isolated Claude instances with their own context windows:

1. Research-heavy tasks, where gathering context means reading dozens of files.
2. Multiple independent tasks, which have no dependencies between them.
3. Work that needs a fresh perspective, free of conversation history.
4. Verification before committing, when a second opinion is warranted.
5. Pipeline workflows, made of sequential stages with clear handoffs.